# Troubleshooting: "Our prompt restricts Claude, so why is the offering still promptable?"

**Symptom.** A team building a legal research assistant on Claude Platform wrote a system prompt that tells Claude to discuss only legal topics. The team assumed this made the assistant non-promptable, meaning an offering that reliably limits the instructions to Claude, the output from Claude, or both.

**Diagnosis.** Ask two questions about what an end customer (one of your own customers) can do in the offering:

1. Can they tell Claude what to do in their own words? Here they can. Typed requests count as open-ended instructions even when the product adds a system prompt.
2. Can they get back whatever they ask for? They receive Claude's answers as written, so the output isn't limited either.

Two yes answers make the offering promptable. Covering a single field, such as legal research, doesn't change the result.

**Cause.** A "no" to either question counts only if your product enforces it, and a system prompt by itself does not provide that enforcement. An offering becomes non-promptable through guardrails, which enforce its limits.

**Fix.** There are two options:

- Keep the assistant as it is and classify it as promptable.
- Redesign it so that the instructions, the output, or both are limited, and back that limit with guardrails. Instructions are limited when end customers click a button, pick an option, or supply content, and only you write the instructions. Output is limited when they get only what your product allows.

**If the answer is still unclear.** Contact your Anthropic account team before you go live. Describe what end customers can enter, what they see, and how you enforce the limit. Treat the offering as promptable until you have an answer.